**AWS client in the Anthropic Python SDK**

The AWS client in the Anthropic Python SDK is the client for Claude Platform on AWS. It was added in version 0.101.0, released on 2026-05-11, as that release's one listed feature. It arrived separately from the Bedrock Mantle client, which the SDK had created earlier, in version 0.91.0 on 2026-04-07.